**Index methodology tools in the MSCI Connector**

The MSCI Connector for Claude has three tools named for index methodology: `list_index_methodologies`, `search_index_methodology` and `search_index_methodology_stack`. The first begins with `list` and uses the plural "methodologies". The other two begin with `search`, and their names differ only in the `_stack` ending. They appear in the connector's tool list in the Claude marketplace, beside index data tools such as `fetch_index_data`.